Tomorrow holds two tasks for a litigation counsel at a publishing house. She must see which of her thirty cases have gone quiet or have dates approaching, and she has a call with an outside firm about one copyright dispute. The `litigation-legal` plugin in Anthropic's anthropics/claude-for-legal repository has a separate command for each:

```
/litigation-legal:portfolio-status
/litigation-legal:matter-briefing [slug]
```

The first produces a portfolio rollup showing risk distribution, upcoming deadlines and stale matters, which answers her question about the thirty cases. The second produces a deep briefing on the one matter identified by `[slug]`, its short name. That briefing is read-ready before a call with the GC (general counsel) or outside counsel. Both the status rollups and the deep-dive briefings read from the log that intake builds.